Claude Fable 5.2 has a reliable knowledge cutoff of June 2026, and its training data cutoff is also June 2026. A reliable knowledge cutoff is the date through which a model's knowledge is most extensive and reliable. Claude Haiku 5.5 shares the June 2026 reliable knowledge cutoff. Claude Opus 5.6 and Claude Sonnet 5.6 reach four months further, with a reliable knowledge cutoff of October 2026.